# Field Guide: The Four Error Types That End a Workflow Run

An agent in Claude Managed Agents (beta) can write a workflow, a program that runs other agents on session threads. When a run of that workflow ends badly, its `workflow_run.status_ended` event has a `result` of this shape:

```json
{"type": "error", "error": {"type": "timeout_error", "message": "..."}}
```

| `error.type` | What happened |
| --- | --- |
| `timeout_error` | The run hit its lifetime limit, which the agent can set when starting it. |
| `program_error` | The workflow itself failed. |
| `thread_limit_error` | The run exceeded its limit on the agents that a workflow starts. |
| `unknown_error` | The server couldn't continue the run, or the run exceeded another of the server's limits on workflows. |

**Spotting a timeout.** The lifetime keeps passing during a pause, and time spent waiting on your client counts toward it. A run that did little work but sat paused can therefore time out.

**Spotting a program failure.** Three causes share this type. The workflow's code failed; the workflow broke a rule for workflows other than a limit; or one of the run's threads failed or couldn't be created, and the workflow let that end the run.

**Telling the limits apart.** Too many agents started gives `thread_limit_error`, an expired lifetime gives `timeout_error`, and the server's other workflow limits fall under `unknown_error`.

**Seeing the error twice.** A run that ends in `error` first gets a `workflow_run.error` event with the same error: a `type` and a `message` that is safe to log. Log that event, but wait for `workflow_run.status_ended` before treating the run as over. The server also uses `workflow_run.error` for a start that it refused. If the event's `workflow_run_id` is `null`, no run started and there is nothing to track.